**We expanded into Brazil and Germany, and our Claude ticket routing report still shows a single accuracy number. Can we leave it like that?**

Break it out by language. The multilingual handling criterion assesses how accurately Claude routes tickets written in several languages, and you measure it by computing routing accuracy for each language separately.

Then compare each non-primary language, here Portuguese and German, against your primary one. Some loss is within the goal: aim for an accuracy drop of no more than 5–10 percent for non-primary languages. A language that falls further behind than that has missed the target, and a combined figure wouldn't show you which one it is.